Token limits are hard caps on how much text a prompt to Claude can hold. They constrain the approach of extracting a whole document and placing it in one prompt: a very long document simply won't fit. Retrieval Augmented Generation (RAG) works around this barrier by splitting the document into smaller pieces, called chunks, and including only the ones relevant to the user's question, so the full text never has to go into a single prompt.